Claude in Chrome gives Claude a way into tools that have no connection to Claude, such as internal dashboards, legacy systems and vendor portals. It can view the page that the user is on and act there: reading and typing text, clicking links, navigating between pages and filling out forms. It does this with the logins the user already has.